**Reply to a colleague: why your market-research agent sees no websites**

You wrote that your Claude Managed Agents session, started from the Python SDK, is meant to collect competitors' current prices and comes back with nothing. Two separate settings control web reading, and both have to permit it.

Start with the agent. You copied this toolset entry from our code reviewer:

```python
{
    "type": "agent_toolset_20260401",
    "default_config": {"permission_policy": {"type": "auto"}},
    "configs": [
        {"name": "web_fetch", "enabled": False},
        {"name": "web_search", "enabled": False},
    ],
}
```

That is a complete entry for the built-in toolset with the `auto` permission policy, under which a call can pause for approval, and with both web tools switched off. It suits a reviewer. A job that reads live prices cannot use it, because such an agent needs `web_fetch` and `web_search` both set to `enabled: true`.

Next comes the environment. Suppose the tools are on and still return no page and no search result. With `limited` networking, those two tools reach only the hosts named in `allowed_hosts`, and an empty list leaves them nothing to reach. Add the sites your job reads. Bear in mind that listing a host opens it to the sandbox as well, not just to the web tools.

You asked whether `unrestricted` networking would be quicker. Its reach is much wider: the whole sandbox gets full egress, meaning outbound access, rather than only `web_search` and `web_fetch`. It is the mode for jobs whose sites cannot be listed ahead of time, and anyone who accepts it should keep secrets and sensitive files out of that sandbox. You already have the names of your competitors' sites, so `allowed_hosts` covers your case.